Ban-the-box and salary-history limits are two of the checks in the hiring-review skill of Anthropic's employment-legal plugin (repository anthropics/claude-for-legal). The ban-the-box check asks whether the jurisdiction or locality restricts the timing or scope of criminal-history inquiries. The salary-history check asks whether the jurisdiction restricts asking about a candidate's prior salary or relying on it. Both belong to Step 4, in which Claude researches jurisdiction-specific requirements for each hire.